Before launch day for a concert-setlist trivia app, its developer wants proof that Anthropic, sitting out on the internet, can see what it needs from the company's Idira tenant.

For Workload Identity Federation, Anthropic has to fetch the public keys of the Idira Secure Workload Access (SWA) trust domain. The test must be run from outside the company's network and with no credentials attached. Request the OpenID Connect (OIDC) discovery document at the trust domain's `oidc_discovery_url`, shown here for tenant `acme` and trust domain `prod.example.com`:

```bash
curl -sS "https://acme.secretsmgr.cyberark.cloud/api/swa/trust-domains/prod.example.com/.well-known/openid-configuration"
```

Two checks follow. The `issuer` in the response must be an exact match for the issuer URL, which is the discovery URL without `/.well-known/openid-configuration`. Then a request to the document's `jwks_uri` URL must return a `keys` value that isn't empty. If either request fails, Anthropic's access to the issuer needs attention first.